A clean exit and a printed score show only that an eval runs. If its numbers mislead, tuning a Claude-powered app against them raises an artifact, the team announces a win, and the release contains no real gain, which is a worse outcome than skipping the exercise. This is the gap between a runnable eval and a trustworthy one that `/claude-api hillclimb` closes before round 1.